`role` labels each turn in a trace file, the JSON list of turns that stores one case's conversation in a Claude app eval built with the claude-api skill. Turns follow conversation order, and each has its text in `content`. With a single tool use, the roles run `system`, `user`, `tool_call`, `tool_result`, `assistant`:

```json
[
  {"role": "system", "content": "You are a helpful trading assistant."},
  {"role": "user", "content": "What's AAPL trading at?"},
  {"role": "tool_call", "name": "get_quote",
   "content": "{\n  \"symbol\": \"AAPL\"\n}",
   "thinking": "Need the current price."},
  {"role": "tool_result", "content": "{\"price\": 187.42}"},
  {"role": "assistant", "content": "AAPL is trading at $187.42."}
]
```